The cold-start-interview skill in Anthropic's legal-clinic plugin (claude-for-legal repository) builds a fresh clinic profile from two inputs: the supervising attorney's answers and documents uploaded during the interview, such as the handbook, filing guides, local rules, intake forms and example case files. It does not read personal Claude history, other conversations or the home-directory CLAUDE.md. If something relevant, like the school or practice area, came up earlier in the conversation, Claude is told to ask before folding it in. Nothing enters the configuration unless the attorney types or approves it.